# Three credentials in a self-hosted Managed Agents deployment

A self-hosted environment for Claude Managed Agents (beta), where tools execute in your own container, involves three credentials. Each belongs in a different place.

**The environment key** (`ANTHROPIC_ENVIRONMENT_KEY`) is generated in the Console on the environment page, and a worker uses it when polling Anthropic's work queue.

**The per-session secret** (`ANTHROPIC_WORK_SECRET`) arrives with a work item and has to reach the SDK's `EnvironmentWorker` (Python, TypeScript, Go) when the session has memory stores attached. If it is missing, the worker logs `the work item carried no sessions token` (in Go, `ErrSessionMemoryNoToken`) and fails the item. Either the spawn script did not forward the secret, or memory on self-hosted is not enabled for the organization. Forward `ANTHROPIC_WORK_SECRET` into the sandbox first. A worker that polls and runs in one process and still logs the message is a case for support.

**The organization API key** (`x-api-key`) authenticates the control-plane calls for monitoring and controlling the queue: `stats` and `stop` under `client.beta.environments.work.*`. These calls use that key rather than the environment key, along with the `managed-agents-2026-04-01` beta header. Keep the key off the worker host: setting `ANTHROPIC_API_KEY` there puts an organization-scoped credential within reach of the agent's tool calls.

Stopping a work item therefore happens from a separate machine. In Python:

```python
import anthropic

client = anthropic.Anthropic()  # on an operator machine, not the worker host


def stop_item(work_id: str, environment_id: str):
    return client.beta.environments.work.stop(work_id, environment_id=environment_id)
```

The call returns `work.state`. Its REST form is `POST /v1/environments/{id}/work/{work_id}/stop`, and its CLI form is `ant beta:environments:work stop`.